Sofia, a game developer at a hotel conference, runs `claude --teleport` to resume remote work on her laptop. The hotel network gives her no path to Anthropic's API, and Claude Code prints:

```text
Cloud sessions aren't available: couldn't reach api.anthropic.com to load your organization's policy. Check your network or proxy.
```

Claude Code tried to load her organization's policy for cloud sessions, and the request failed because there was no route to the API. This wording appears when you start, resume or message a cloud session from your shell with a flag such as `--cloud` or `--teleport`. Before v2.1.296, the same failure printed `Couldn't verify your organization's policy for cloud sessions` instead.

Sofia checks her network or proxy, then runs the command again.